`work.data.type` does not need to be inspected in a drain loop for a Claude Managed Agents self-hosted environment. The loop can send every item from the work poller straight to `handle_item`, the SDK worker method that services one claimed item, because that method skips non-session work items on its own. A conditional on the type in front of the call would repeat filtering that the handler already performs.